Declining a change, or leaving an email draft unsent, does not keep the content out of an organization's custom OpenTelemetry collector. Claude for M365 add-ins such as Claude for Outlook capture a tool input as the tool begins and deliver it once the tool's span ends, regardless of what the user decides afterward. Should the task pane close mid-run, the add-in still attempts to send the span, and both the span and its log record then lack the `tool.success` attribute.